Before approving a Claude add-on for his finance team, a controller named Walt wants an inventory of the know-how it packages, separate from the commands people type.

The Data Analyst plugin in Anthropic's GitHub repository anthropics/knowledge-work-plugins lists that know-how as skills, each covering one area of analyst work. It includes six:

```
sql-queries
data-exploration
data-visualization
statistical-analysis
data-validation
interactive-dashboard-builder
```

In order, they cover SQL practice and performance, profiling and assessing data, choosing and coding charts, statistics, QA (quality assurance) before delivery, and building HTML/JS dashboards. Walt can tell the two lists apart by form: the plugin's six slash commands, such as `/analyze` and `/validate`, begin with a slash, while the six skill names do not.